A graduate student with a freshly wiped laptop wants to try a per-session agent cluster at home and needs a checklist of what to install before starting.

Running the Kubernetes tier of the Claude Agent SDK hosting cookbook (anthropics/claude-cookbooks) locally has five prerequisites, each with a specific job. kind provides a local Kubernetes cluster that runs inside Docker. kubectl applies the manifests and inspects the cluster. docker builds the container images. `openssl` generates the TLS certificate for the egress proxy, the service that forwards agent requests to Anthropic's API. Finally, `ANTHROPIC_API_KEY` must be set as an environment variable, for example:

```bash
export ANTHROPIC_API_KEY=sk-ant-...
```

With the four tools installed and the key exported, the student can run `./kind-quickstart.sh` from `hosting/kubernetes`.